**Q: For the web fetch domain lists on `anthropic_beta_bedrock_agent`, I was going to paste full URLs, and leave an empty list when I have nothing to filter. That works, doesn't it?**

Neither will work. In the Anthropic Terraform provider, this resource defines a Managed Agents agent on Amazon Bedrock, and its `web_fetch` config has two domain lists, `allowed_domains` and `blocked_domains`. Every entry in either list is a plain hostname such as "docs.example.com", with no scheme, port or path. An empty list is rejected, so when there is nothing to filter you omit the field. Each list also has a ceiling of 64 entries.

```terraform
configs = [{ web_fetch = { allowed_domains = ["docs.example.com"] } }]
```